**`user.tool_confirmation` in Claude Managed Agents**

`user.tool_confirmation` is the event a client sends to answer a tool call that is paused for approval in a Claude Managed Agents session. Its `tool_use_id` holds the event ID (`sevt_...`, not a `toolu_` ID) of the event that triggered the pause. Its `result` is `"allow"` to approve the call or `"deny"` to reject it, and a rejection can add a `deny_message`.

```json
{ "type": "user.tool_confirmation", "tool_use_id": "sevt_abc123", "result": "allow" }
{ "type": "user.tool_confirmation", "tool_use_id": "sevt_def456", "result": "deny", "deny_message": "Read .env.example instead" }
```